# Planning Setup and Teardown for Integration Tests on Claude Managed Agents

An integration suite that creates real resources must also remove them. In Claude Managed Agents (beta), the removal method depends on the resource, so a fixture library needs one rule per type. The names below are the Python and TypeScript SDK methods under `client.beta`.

**Agent fixture.** No call deletes an agent. The only option is `agents.archive`, and it cannot be undone: the agent becomes read-only, no unarchive exists, and new sessions cannot point at it. A suite that shares one agent across tests must not archive it between tests, because the next session create could not use it. Archive only agents made for a single run. Session Threads have the same method gap, offering `sessions.threads.archive` with no `delete`.

**Fixtures with a choice.** Environments, Sessions, Vaults, Credentials and Memory Stores each provide `delete` as well as `archive`. Teardown for throwaway test data can call `environments.delete`, `sessions.delete`, `vaults.delete`, `vaults.credentials.delete` and `memory_stores.delete`.

**Fixtures without archive.** Session Resources, Files, Skills and Memories support `delete` alone. A generic teardown helper that archives everything has nothing to call for these four.

**Memory Versions.** Neither removal method exists here. The available operation is `memory_stores.memory_versions.redact`, so keep versions out of the delete and archive loops.

**Setup naming.** A helper that calls `create` on every resource misses one case: a resource joins a session through `sessions.resources.add`.

**Go suites.** Tests written with the Go SDK use `Sessions.Resources.Add` for that step. They read the event stream with `Sessions.Events.StreamEvents`, whereas Python and TypeScript tests call `sessions.events.stream`.